**Q: For files my MCP tool returns to Claude, is an approximate size OK? I also have a hex SHA-256 handy.**

Neither works as is. A download target from a Claude connector must state the exact `size` and the real `mimeType`. The `digest` is the SHA-256 of the whole file, written in base64url with no padding, so convert your hex value first:

```json
"digest": {
  "algorithm": "sha-256",
  "value": "Oc8Nw8lkNGMsrnY87ttPsxM_LQMU2sEeeLbd6zmwGmI"
}
```

State the digest if you have it. When Anthropic's servers fetch the file, the download fails if the bytes don't match `size` or `digest`. These fields belong to each entry of the `downloads` array in the experimental `io.modelcontextprotocol/files` extension.